# Decision Guide: Cancelling an MCP Request on Streamable HTTP or stdio

Version 2026-07-28 of the Model Context Protocol (MCP) specification makes cancellation of in-progress requests optional, and says a client SHOULD signal when a request it issued ought to be terminated. The form of the signal depends on the transport, so begin by checking which one the connection uses.

| | Streamable HTTP | stdio |
|---|---|---|
| Per-request stream to close | Yes, the SSE response stream | None |
| Client's action | Close that stream | Send `notifications/cancelled` with the request ID |
| Role of `notifications/cancelled` | Neither required nor expected | The client MUST send it |

**If the connection uses Streamable HTTP,** close the SSE response stream for the request. The server MUST treat the client's disconnect as cancellation of that request, so no further message is needed.

**If the connection uses stdio,** no stream belongs to the request alone, which leaves nothing to close. The client MUST send a `notifications/cancelled` notification that references the request ID.

**If the trigger is a timeout,** the same choice applies. Implementations SHOULD put a timeout on every request they send, to avoid hung connections and resource exhaustion. When the period passes with neither a success response nor an error response, the sender SHOULD cancel the request and stop waiting. On Streamable HTTP that cancellation is the closing of the request's response stream. On stdio it is the `notifications/cancelled` notification carrying the request's ID.